**Q: What does `main()` look like for a headless Zoom bot on Linux? What keeps it running?**

A: A GLib main loop keeps it running. In the example from the Linux Meeting SDK guide of the Zoom plugin for Claude, `main()` first calls two functions the example defines itself: `InitMeetingSDK()`, which initializes the Zoom Meeting SDK, and `AuthMeetingSDK()`, which authenticates with a JWT. It then creates the loop with `g_main_loop_new(NULL, FALSE)`, registers a timeout with `g_timeout_add(1000, timeout_callback, loop)`, and calls `g_main_loop_run(loop)`. The timeout callback returns `TRUE` to keep running.

```cpp
#include <glib.h>

GMainLoop* loop;

gboolean timeout_callback(gpointer data) {
    return TRUE;  // Keep running
}

int main(int argc, char* argv[]) {
    InitMeetingSDK();
    AuthMeetingSDK();

    loop = g_main_loop_new(NULL, FALSE);
    g_timeout_add(1000, timeout_callback, loop);
    g_main_loop_run(loop);

    return 0;
}
```